**`structuredContent` and `content` in an MCP App tool result**

`structuredContent` is the part of a tool result that the MCP App, the server's interactive UI inside a Claude conversation, reads to draw itself. `content` holds text, and it stays in the result for hosts that don't render UI. The `roll_dice` tool in Claude's MCP Apps quickstart returns both from its JavaScript handler:

```js
return {
  content: [{ type: 'text', text: `Rolled ${count}d${sides}: [${rolls.join(', ')}] total=${total}` }],
  structuredContent: { sides, count, rolls, total },
};
```